A product roadmap helped win over Canva even though the product itself was in its very early days. Samantha Garrett, head of the design platform's internal AI Solutions team, said the company was impressed by the plans and expected the offering to keep evolving in ways that aligned with its needs. Canva also felt Claude was "built enterprise-first." The product in question, as Anthropic's customer story records, was Claude for Work.